An engineer on a customer-survey analysis product suspects that her long standing instructions are what makes the summaries stiff. She wants one trial run with no instructions at all, on another model, while production carries on unchanged.

On Claude Platform, a Managed Agents session can do both through the `agent_with_overrides` form of its `agent` parameter, which changes the configuration for that session only. The Python SDK call is:

```python
session = client.beta.sessions.create(
    agent={
        "type": "agent_with_overrides",
        "id": agent.id,
        "model": "claude-opus-5-6",
        "system": None,
    },
    environment_id=environment_id,
)
```

The `model` value swaps in `claude-opus-5-6`, and `"system": None` clears the system prompt. Fields left out, such as `tools`, are inherited from the agent's latest version, because no `version` is given. The swap replaces the whole `model` object, so the agent's `effort` setting is not carried over and any `inference_geo` pin is cleared.